**I wrote `if result["status"] == "running"` to spot progress updates in my Claude async tool loop, and it matches too much. Why?**

That check also matches the first result of every async call. With async tools on the Claude Messages API, you answer a slow call at once with a `tool_result` block whose `status` is `"running"`. A progress update, sent later while the work continues, has exactly the same `status`. The field can't separate the two.

The distinction still matters. In the sample Python async tool loop, `add_results` is the function that builds the message of tool results. Once you add progress updates, it has to tell a call's first running result from an update, so it needs something other than `status` to decide.